**I usually approve Claude Code's tool calls with one tap in Remote Control, but for one MCP tool the quick button is gone and I get the whole prompt. What changed?**

That tool likely carries the `anthropic/requiresUserInteraction` annotation, which an MCP server's author sets to `true` under `_meta` in the tool's `tools/list` entry to demand explicit approval. Surfaces such as Remote Control and applications built on the Agent SDK normally offer one-tap approval of tool calls. For a tool with this annotation, Claude Code holds back the one-tap action and presents the tool's full permission prompt in its place. The approval then comes from a person who answers the prompt, and a tap alone doesn't count.